A production planner learns that last night's downtime file never arrived, although the plan and output files did. Does the stored day still count as whole?

No. In the claude-for-manufacturing plugin's pulse day record, the daily row per site that the morning plant pulse writes, `data_complete` is true only when the planning, production output and downtime exports each cover the whole production day. One absent export makes it false. The required `gaps` list then names each missing, stale or partial input, and it is empty only when `data_complete` is true. A complete day looks like this:

```yaml
data_complete: true
gaps: []
backfilled: true
```

The third flag tells the planner where the row came from. `backfilled` is true when the first run's back-fill wrote the record rather than the run for that day.